**Troubleshooting Claude Design: the components in a prototype look wrong**

Claude Design builds clickable prototypes and can use a product's real components. A design system is the place in Claude where a team's colors, type and components are kept. These symptoms have known causes.

**The buttons resemble ours but aren't ours.** Claude probably didn't have your components. In that case it draws a lookalike; only with the real components does the prototype match what engineers will build. Set up a design system or request the design from Claude Code in the repository.

**Claude used a different component than intended.** Name the one you want in the prompt, as in "use the ProductCard component", or refer to an existing screen with "follow the same layout as the settings page". In a large repository, also say which package or folder holds the components.

**The prototype shows last release's components.** A design system synced from code stores a copy of the components as they were at the last sync. Run the sync again after a release.

**A teammate's designs don't follow the organization's design system.** Once an organization sets a default, Claude uses it for any design the team starts, but individuals can override it. Check whether that teammate has set a personal default or turned the organization's default off.

**A real component needs to look different on the artboard.** An artboard is the area of the canvas holding one screen, and real components appear there exactly as the code defines them. To change one, ask Claude.